The delete endpoint of Claude's Message Batches API takes the ID of a message batch as its last path segment:

```
DELETE /v1/messages/batches/{batch_id}
```

A message batch is a set of Messages requests submitted together for asynchronous processing. After processing, the call can be made at any time the developer chooses, without waiting for the retention period of up to 29 days to elapse. A batch that is still in progress is the exception and must be canceled first.